Deciding which technical debt to address first can start from three questions: how much an item slows the team down, what happens if nobody fixes it, and how hard the fix is. The answers become 1-5 scores named Impact, Risk and Effort. Effort works in reverse, so an easier fix ranks higher. This scoring method is the prioritization framework of the `tech-debt` skill, part of the Engineering plugin in Anthropic's anthropics/knowledge-work-plugins repository.